**A conversation on a developer's first week with a Claude ticket router**

The new developer had inherited a service that sends each support ticket to `claude-haiku-5-5` through the Claude API and receives an intent, the label for what the customer wants. She asked her mentor why some tickets kept landing in the wrong queue.

"Look for patterns before you change anything," he said. "Some kinds of ticket are known to trip up a classifier like this, and the usual remedy is to add explicit instructions or examples to the prompt that show how each kind should be handled."

She wanted to know which kinds.

"Three come up often. The first is the implicit request, where the customer never asks outright. Someone writes, 'I've been waiting for my package for over two weeks now.' No question appears in that sentence, yet it might be a request for order status. Collect real customer messages of that type and put them in the prompt, each next to the intent behind it."

"And the angry tickets?"

"That's the second kind. When a customer is dissatisfied, Claude might attend to the feeling and lose the problem underneath. The prompt has to give directions on when sentiment takes priority and when it doesn't."

She opened a ticket that mentioned a refund, a network fault and a late order in one paragraph.

"There's the third," he said. "With several issues in a single interaction, Claude might have trouble finding the primary concern. Spell out how the intents are prioritized, and it can rank what it extracts better and pick the main one."

She asked whether fixing those three would finish the job. He said it might not, because their own tickets could hold edge cases unique to their situation, and she should watch for those too.